**Multiple entries in the `configurations` array**

`configurations` in `.claude/launch.json` can hold several preview servers for the Claude Desktop Code tab, each with its own `cwd`, a working directory relative to the project root. In this monorepo setup, `frontend` picks a free port if 3000 is taken because `autoPort` is `true`. The `api` entry sets `autoPort` to `false` and so requires port 8080 exactly.

```json
{
  "version": "0.0.1",
  "configurations": [
    {
      "name": "frontend",
      "runtimeExecutable": "npm",
      "runtimeArgs": ["run", "dev"],
      "cwd": "apps/web",
      "port": 3000,
      "autoPort": true
    },
    {
      "name": "api",
      "runtimeExecutable": "npm",
      "runtimeArgs": ["run", "start"],
      "cwd": "server",
      "port": 8080,
      "env": { "NODE_ENV": "development" },
      "autoPort": false
    }
  ]
}
```